An operations director has a few enthusiastic AI users at head office and dozens of branches that barely touch it. He wonders what another multi-site nonprofit chose to do next. In Anthropic's case study, YMCA South Australia, which has around 1,250 staff, named near-term priorities for Claude that included three items.

The first was broader adoption through phased change management; IT Manager Regan Marshall had said change management was a bigger investment than the technical implementation. The second was expanding custom skills for structured site autonomy. That term refers to skills that let center managers develop rough program ideas into well-structured proposals, reviewing financials and checking organizational alignment, without corporate services involvement at the ideation stage. The third was packaging AI tools so any staff member can access them. These were stated as priorities for the near term, not as finished work.